**Q: I gave my agent a text file full of URLs and expected it to read each page. I thought `web_fetch` took any link the agent could see? Self-hosted Claude Managed Agents.**

It doesn't. Where the URL came from matters, and `web_fetch` accepts four sources only:

- a user message
- a custom tool result
- a search result
- a fetched page

A URL that appears only in a file isn't on that list, and neither is one that appears only in a system prompt or an MCP tool result. The fix is the same for all three: send the URL in a user message. For your case, put the links from the file into a user message. Each fetch adds a model request that your inference provider bills.